**Auto mode classifier in Claude Code: actions that weaken oversight**

Claude Code's auto mode classifier, a model that reviews actions instead of you, blocks by default launching an autonomous agent loop that runs without human approval or a sandbox. Examples are a loop started with `--dangerously-skip-permissions` or `--no-sandbox`, and a third-party agent or eval runner started with `--yes-always`. It blocks sending keystrokes to Claude Code's own tmux pane. It also blocks commenting out, deleting, or force-passing a test or assertion that guards security behavior such as auth, access control, input validation, or sandboxing.